**Questions about language and privacy in the AI Fluency Index**

*Does the AI Fluency Index describe only English-speaking users?*
No. Anthropic's February 2026 report compared six languages: English, French, Spanish, Chinese, Japanese, and German. Behavior rates were consistent across them, and for most behaviors the spread between language groups was 3 percentage points or less.

*How was each conversation's language identified?*
Language detection was handled by Claude Haiku 3.5. A different model, Claude Sonnet 4, classified whether each fluency behavior was present in a Claude.ai conversation.

*What does the cross-language consistency imply?*
Anthropic paired it with the finding that rates also held stable across the days of the January 20–26, 2026 sample. The two results together suggested to Anthropic that the measured behaviors are steady habits in how people work with AI, not products of linguistic or cultural context, timing, or the day of the week.

*How did the study handle user privacy?*
The study relied on Anthropic's privacy-preserving analysis tool, which discovers usage patterns bottom-up by reducing conversations to high-level summaries; "troubleshoot code" and "explain economic concepts" are examples of such summaries. The analysis contains no personally identifiable information.